Several chapters of one course should share the same theorem numbering scheme, color choices, formatting standards and visual preferences, even when each is converted in a different conversation. Keeping them consistent depends on Claude carrying that context from one chat to the next. For multi-chapter conversions, the way to get this is to create a Project, which maintains context across conversations so that Claude remembers those decisions.